Stored files do not always mean usable skills. In Claude Platform's Plugins API, an upload that ended in a `5xx` or a lost response can be saved while the step that registers its skills with claude.ai remains incomplete. Members then cannot use the plugin's skills, even though you found your version in the list. The API exposes no field for this state. Once the scan and the installation settings are ruled out, follow the procedure written for the `registration_pending` error, which depends on whether the plugin is pinned.